Downloads of file content made with `GET /v1/files/{file_id}/content` leave an entry in the compliance activity feed of the Claude API. Each entry says which file was fetched by giving its tagged ID in `file_id`. The entry is a `PlatformFileContentDownloaded` object whose type is `platform_file_content_downloaded`. The `activity_types[]` query parameter, which filters the feed by type, narrows the list to these downloads:

```
GET /v1/compliance/activities?activity_types[]=platform_file_content_downloaded
```